# How to keep manual approvals in Claude Cowork on a Team plan

"Automatically approve" is rolling out as the default mode for Claude Cowork on Team plans. These steps are for an organization that prefers members to approve actions themselves.

1. **Keep "Manually approve" as the starting mode.** Open **Organization settings > Capabilities** and turn off **Start new tasks in "Automatically approve" mode**. This setting controls whether new chats and tasks can start in that mode, and it takes effect as the Team rollout proceeds. It is on unless it's turned off or **Allow "Automatically approve" mode** is off.

2. **Account for what step 1 leaves alone.** Anyone who has already chosen a mode keeps it, scheduled tasks are unaffected, and members remain able to change modes during any session.

3. **Remove the mode entirely, if that is the goal.** On the same page, turn off **Allow "Automatically approve" mode**, which is on by default. Members' mode selectors then stop showing "Automatically approve."

4. **Check connector approvals.** In **Organization settings > Cowork**, under **Permissions**, leave **Allow "Always allow" for connector tools** off, which is its default. Members then can't skip per-task approval for write-capable connector tools.

5. **Tell members what to expect from step 4.** The approval dialog shows "Allow for all tasks" grayed out, even for tools that organization-wide tool policies permit. Always-allow choices saved earlier for write tools are not honored until the setting is turned on. A tool that only reads is exempt solely when its connector annotates it as read-only, and most custom connectors supply no such annotations, so all of their tools are gated.